4KB, counted in UTF-8 bytes and not in characters, is the serialized size above which the message reporting a completed turn is dropped instead of reaching a device connected to the Claude desktop app. Below that limit, the device gets the raw SDK content array once per completed turn, including text blocks, tool calls and other message content, in the form `{"evt":"turn","role":"assistant","content":[...]}`. The Hardware Buddy BLE Protocol calls these one-shot messages turn events.